**Do hooks still run after work is delegated?**

When a Claude Agent SDK agent hands a subtask such as research or review to a subagent, hooks keep firing inside that subagent. It makes no difference which way the hook was defined. A callback given to `query()`, known as a programmatic hook, is triggered there. So is a hook written in `settings.json`, known as a filesystem hook, which covers the main agent together with whatever subagents it spawns.